The `runbooks.json` file is part of the data for the `ops` tool category in the freeform breakout of Anthropic's Agent SDK workshop, next to `services.json` and `alerts.json`. It contains a JSON array of runbooks. Each runbook has an `id` prefixed `RB-`, a `title`, a `summary` and `steps`, which is an array of strings:

```json
[{"id": "RB-...", "title": "...", "summary": "...", "steps": ["...", "..."]}]
```